An airline-catering group has a Slack workspace for each airport kitchen, joined in an Enterprise Grid, and one menu-changes channel is shared across them. Claude has to stay quiet there. The developer looked at one kitchen's workspace, saw Claude off, and concluded that deleting the channel from Claude Tag was safe.

For a channel shared across an Enterprise Grid, that check isn't enough. A removed channel inherits whether Claude is on, and calling List Slack Workspaces with `include_inherited` set to `true` doesn't settle the outcome for such a channel. When Claude must stay off, keep the channel in Claude Tag and limit Claude in it.

Removal isn't a dependable cleanup here either, since the shared channel's memory and other data can remain afterward. The Claude Tag API is in beta and available only to Claude Enterprise organizations.